To catch typos early, a developer at an airline-catering firm wants typed classes for the JSON her service receives about Claude's Slack configuration. She would like to share code between the workspace class and the channel class.

In the Claude Tag API (beta, Claude Enterprise organizations only), which configures and audits Claude as a Slack teammate, both objects have the same top-level fields: `type`, `id`, `slack`, `settings`, `sources`, `created_at`, and `updated_at`.

`settings` and `sources` share one set of six keys. A workspace's `settings` looks like this:

```json
{
  "enabled": null,
  "instructions": "Keep answers brief.",
  "model": null,
  "environment_id": null,
  "guest_policy": null,
  "reply_mode": null
}
```

The values differ between the two: `instructions` is text in `settings` and a list in `sources`. Her classes also need to accept `null`. The `slack` object holds `workspace_id`, plus `channel_id` on a channel.